The night before a signing, a junior lawyer has to do a last check of an employment agreement for errors, and she wants both an overall picture and a closer look at one heavily edited part. Among the 20 tools that the Definely plugin lists in the Claude marketplace, three concern proofing and issues:

```
get_proof_issues_in_this_section
get_proof_summary_for_document
get_issues_list
```

Their names point to different scopes. `get_proof_summary_for_document` is about the whole document, which matches her wish for an overview. `get_proof_issues_in_this_section` is about a single section, such as the part that was edited most. `get_issues_list` gets a list of issues. Definely, described in its listing as structured contract review tools for legal teams, says that its MCP server, which gives AI assistants these tools, can be used to catch broken links and inconsistencies.